The cash-flow-snapshot skill is part of Anthropic's Small Business plugin, kept in the anthropics/knowledge-work-plugins GitHub repository. It produces a 30/60/90-day cash flow forecast that carries percentage-variance confidence bands and risk flags that name specific risks. Its output comes in two parts: a concise summary in the chat, and a downloadable XLSX workbook built with the xlsx skill.